The harness sha, which `--approve-harness` records for the Claude API skill's eval runner `runner-scaffold.mjs`, detects changes in the files it digests and does nothing more. It leaves out `node_modules/`, along with any file that `_state.json.harness_paths` does not list. It should not be read as a security boundary. When the hillclimb loop, which runs rounds of eval variants, later allowlists the runner command so those rounds run unattended, the boundary is that allowlist entry.